**Sketch MCP server: exploring designs and Libraries**

Sketch's MCP server lets users explore designs and Libraries with Claude, according to the Sketch listing on the Claude marketplace. The listing ties this capability to a specific job: comparing code to components in Sketch and fixing inconsistencies. It is the first capability on the listing's list, and it relies on the local server built in to the Sketch Mac app.